Gather two things before applying as an individual: a phone with a camera, in case a live selfie is requested, and the physical copy of a valid government-issued photo ID. A passport, national identity card, driver's license, or state/provincial ID card works, but a photocopy does not. Applying for a company adds three items to that list, namely the business registration number, address, and legal name. These are the verification details that Anthropic's Cyber Verification Program (CVP) for Claude requires in all tiers.